In the new projects experience, where a project is a single ongoing conversation that Claude coordinates, one Compliance API endpoint removes a project along with Claude's memory for it, its attachments and its remote sessions, halting any session in progress. On success the deleted items disappear from API responses, and erasure of the stored content follows, although certain content can be left behind. Claude Enterprise organizations do this with Delete project.